Everything on by default, two web tools off by name: that is how one example agent for GitHub work in Claude Managed Agents (beta) sets up its tools. The agent, `"GitHub Agent"` on model `claude-opus-5-6`, uses this entry in the `tools` list of `client.beta.agents.create` (Python):

```python
{
    "type": "agent_toolset_20260401",
    "default_config": {"enabled": True, "permission_policy": {"type": "auto"}},
    "configs": [
        {"name": "web_fetch", "enabled": False},
        {"name": "web_search", "enabled": False},
    ],
}
```

The per-tool exceptions sit in `configs`, and the toolset they modify is `agent_toolset_20260401`.